Reviewing Claude's Slack setup for a nonprofit, Fatima finds that every level defers to the one above it on whether volunteers may change a channel's guidance. She can't tell if that leaves editing on or off.

It leaves editing on. Claude Tag's **Channel member edits** setting exists on each scope (the **Slack** page, a workspace, a channel), and a chain of scopes that all inherit resolves to **Allow**. The three options are:

- **Inherit** follows the parent scope's setting.
- **Allow** lets members edit channel instructions from the **Configure** link in Claude's reply footer.
- **Block** stops members from changing channel instructions, the channel's default model, or its **How Claude participates** setting.

Even under **Block**, a channel manager can still change all three in a channel assigned to them.